Claude Platform's Rate Limits API consists of rate limit report endpoints that work at two levels, the organization and its workspaces. The endpoints accept filters. Both the endpoints and their filters are described at `https://platform.claude.com/docs/en/manage-claude/rate-limits-api.md`. This differs from the page at `https://platform.claude.com/docs/en/api/rate-limits.md`, which lists current rate limits by tier and model.